**Q: I heard Heidi Health builds agents with Anthropic's tools and also uses Claude Code. Is that right, and what came of it?**

That matches what Heidi Health's Co-Founder and CEO, Dr. Thomas Kelly, says on Anthropic's healthcare solutions page. He credits Claude's Agent SDK with "a step-change in how we operate," because it turned rigid research processes into adaptive, compliant agents that scale across the organization. On the engineering side, Kelly says Claude Code streamlines Heidi Health's end-to-end development workflow. The results he reports are faster execution, better alignment and a significant uplift in overall team productivity.